Staff at a public library want a chat command that prints the latest memory rebuilds for their reference-desk assistant, most recent on top. The developer was planning to store job IDs and sort them by date.

Claude Managed Agents already returns that view. The rebuilds are dreams, jobs in research preview on the Claude API that turn a memory store and past sessions into a new store. The list call returns all non-archived dreams in the workspace, newest first. With the Python SDK, which adds the `dreaming-2026-04-21` beta header:

```python
for listed_dream in client.beta.dreams.list(limit=20):
    print(listed_dream.id, listed_dream.status)
```

Pagination has two controls: `limit`, which defaults to 20 and can go up to 100, and the `page` cursor for moving through further results. Archived dreams appear only when `include_archived` is set to `true`.